**Q: I rewrote our agent harness so it only appends to history. Can I deploy it to everyone at once?**

Be careful with conversations that are already running. On the Claude API, each `thinking` block carries a signature, and when you replay the block, the preserved-thinking prefix check verifies that the conversation before it is unchanged. A release that changes `system` or `tools` is a change in every conversation in progress, just like rewriting a message. Your append-only fix can itself be such a change if it alters what those conversations send. Keep sending each running conversation the `system` and `tools` of its last successful request, and apply the new versions to new conversations.